**What `anthropic-skills` means in plugin usage data**

`anthropic-skills` is a `plugin_name` value returned by the Claude API's beta Get Plugin Usage endpoint, `GET /v1/organizations/analytics/plugins`. In most cases it is not a plugin that members of the organization installed. The row gathers use of skills that the Claude desktop app adds to some of the Cowork and Claude Code sessions it runs. Anthropic's built-in skills are one example, and skills enabled on a member's account are another.